**The channel changed, but its Claude Tag timestamp didn't**

Someone detaches a Claude Tag Bundle from a Slack channel, and a polling job notices nothing. Neither detaching nor attaching moves the channel's timestamp on its own, so the job should check where the Bundle is attached. A similar gap is possible when a person picks another reply mode for a channel shared across an Enterprise Grid's workspaces, since the timestamp might not move then. The field in question is `updated_at` in the beta Claude Tag API, which only Claude Enterprise organizations can use.